**`/inference-profiles` requests from Claude Code**

`GET /inference-profiles?type=SYSTEM_DEFINED` is a request Claude Code sends to an LLM gateway that uses the Amazon Bedrock format, in addition to its InvokeModel calls. A second kind of request, the `GET /inference-profiles/{profile}` lookup, is conditional: Claude Code makes it when the configured model is an inference profile. The Bedrock format is the one selected by `ANTHROPIC_BEDROCK_BASE_URL` with `CLAUDE_CODE_USE_BEDROCK=1`.